On a school district's file share sits a Claude Desktop installer that technician Marcus saved weeks ago. He plans to push it to every staff Mac in the district's third-party (3P) deployment so that teachers with standard accounts stop seeing administrator prompts at update time. Many of those Macs have updated since he saved it.

The saved file can be too old for the job. When the Claude Desktop `.pkg` is deployed over an existing install, it must be at least as new as the app already on the Mac, because macOS leaves a newer app unchanged. To remove the prompt, it must also be version 7.37095.0 or later.

Marcus should compare the versions on the Macs with the version served at `https://claude.ai/api/desktop/darwin/universal/pkg/latest/redirect`, then deploy a package that matches or exceeds them through the district's MDM (mobile device management) tool.